# The user role is a container, not an author

In a local session transcript from the Compliance API, every message has the role `user` or `assistant`. These transcripts, available to Claude Enterprise organizations, cover sessions on users' machines. Reading `user` as "a person typed this" leads to wrong conclusions, since several kinds of material share that role.

One kind is synthetic. The request's system prompt is never returned, and a marker message takes its place:

```json
{
  "role": "user",
  "model": null,
  "provenance": { "type": "synthetic_marker" },
  "content": [
    { "type": "text", "text": "[system prompt content not shown]", "truncated": true }
  ]
}
```

This excerpt comes from the opening record of a sample Cowork transcript. The ordinary messages that follow it have `provenance: null`, and its assistant turns give the serving model in `model`, there `claude-opus-5-6`. A session normally has one such marker; a session with no available content has none.

Another kind comes from the client. A project instruction file such as `CLAUDE.md` is delivered as regular user-role content. Skill content shows up when the client includes it as message content, and nothing separates it from the surrounding user text. Unlike the marker, it can't be filtered out by a dedicated field.

Instructions are therefore only partly visible. Those that travelled as message content can be read, and those in the system prompt can't. Three more things are missing altogether: thinking blocks, tool definitions, and MCP server configuration. A transcript records which tools were called, but it doesn't list the definitions that were supplied.